**`Bundled Claude Code version`**

`Bundled Claude Code version` is the entry under each release in the Claude Desktop release notes that gives that release's Claude Code version. It matters to organizations whose corporate launcher runs its own copy of Claude Code for Code sessions in Claude Desktop on 3P. Each Claude Desktop update can raise the Claude Code version that it passes to the launcher, so the launcher's copy should be updated before devices update.